# How to route the Claude Security GitHub Action through a model gateway

The Claude Security plugin's GitHub Action, `anthropics/claude-plugins-official/plugins/claude-security`, scans code for vulnerabilities. It can send its model requests through an organization's gateway.

**1. Check the gateway.** It must satisfy Claude Code's gateway requirements, and it must route the models listed for cloud-provider setup as well as the model aliases.

**2. Pick the host name.** Use one whose DNS your organization controls. The action's relay reaches each IPv4 address of that name, including private addresses.

**3. Store a narrow key.** Create one secret, for example `MODEL_GATEWAY_KEY`, with a key that can make model requests and nothing more. The action sends it only as a bearer token.

**4. Update the workflow.** `model_base_url` takes an https URL.

```yaml
      - id: claude-security
        uses: anthropics/claude-plugins-official/plugins/claude-security
        with:
          model_base_url: https://{your-gateway}
          model_auth_token: ${{ secrets.MODEL_GATEWAY_KEY }}
```

**5. Add inputs if the gateway speaks another protocol.**

- Amazon Bedrock: `use_bedrock: "true"` and `aws_region`.
- Google Cloud: `use_vertex: "true"`, `vertex_project_id` and `vertex_region`, with the URL ending in `/v1`.
- Microsoft Foundry: `use_foundry: "true"`.

A Google Cloud gateway requires `model_auth_token`. With another provider, leaving the key out means that your provider's credential goes to the gateway.

**6. Take care with fast mode.** The `fast_mode` input, `false` by default, runs the same model faster at about twice the price per token. Behind a model gateway, turning it on can fail the scan.